**Glossary of approval terms in Claude Managed Agents (beta)**

These terms describe how a person approves tool calls in a Claude Managed Agents session.

**Permission policy.** The rule that controls when an enabled tool runs: `always_allow`, `always_ask` or `auto`.

**`ask`.** The outcome that holds a call until you decide. Every call under `always_ask` gets it. A call under `auto` gets it too whenever the server reaches no determination, so `auto` tools still need an approval path.

**`evaluated_permission`.** The field on a tool-use event that records the outcome (`evaluatedPermission` in Java and PHP, `EvaluatedPermission` in C# and Go). The events that carry it are `agent.tool_use`, `agent.mcp_tool_use` and `agent.custom_tool_use`.

**`user.tool_confirmation`.** Your answer, sent once for each call marked `"ask"`, whichever of the three event types it came from. It holds `type`, `tool_use_id` (the tool-use event's ID, such as `sevt_011CZkZbMpR8aS3Wtv5Yq2Ln`), `result` (`"allow"` or `"deny"`; `Result` in C# and Go) and, to explain a refusal, `deny_message`. One `events` request can carry several of them. Confirming an event with any other outcome returns a 400 error, and that includes calls the server denied under `auto`.

**`requires_action`.** The `stop_reason.type` of a `session.status_idle` event emitted when the session has nothing else to do and calls are still waiting on you. `stop_reason.event_ids` lists them: calls that need a confirmation, and custom tool calls that need a custom tool result. Webhooks can also notify you when a session pauses for input. A session with async tools might never emit this event.

**`evaluation` and `reason_code`.** `evaluation` is an object whose `type` names the policy that produced the outcome. `reason_code` (`reasonCode` in Java and PHP, `ReasonCode` in C# and Go) accompanies an `ask` or `deny` under `auto`. Clients should tolerate a value of either that they do not recognize.